Free-win levers on the Claude API are the cost measures that bring spend down without lowering output quality. The group consists of prompt caching, input-token hygiene (which includes a prompt audit), loop hygiene, output-token hygiene and batch processing. All of them are applied ahead of any tradeoff lever, a tradeoff being a change such as effort or model choice that exchanges cost for intelligence. Batch processing preserves quality but does add latency.